**I've run marketing for years and plenty of tools spit out a month of posts. What does Anthropic's social-content-engine skill claim sets it apart from a campaign generator?**

Its worked example, in the small-business plugin of Anthropic's knowledge-work-plugins repository, points to how later runs go. Three weeks after building a July calendar for the made-up HVAC company Okonkwo Mechanical, Claude opens that standing calendar rather than starting over. It reports status (6 posts published, 2 still queued, a gap starting Jul 30) and offers to extend from the gap date with more of the proof posts that drew the most comments. The example closes on this line about that behavior: "That is the difference between a campaign generator and a content operation."